**I totalled `list_cost` across the threads of my Managed Agents workflow run and assumed that was the full cost. Is it?**

It isn't the complete figure, for two reasons. First, a sum of the threads' `list_cost` values excludes session runtime. Second, each thread's figure is rounded on its own before you add them up.

For background, a workflow run in Claude Managed Agents (dynamic workflows are in beta) is one execution of a program that an agent writes to run many agents, each working in a session thread. To measure the run's usage, add the token counts in `usage` for every thread that has the run's `workflow_run_id`. Summing `list_cost` is the alternative, with those two caveats attached.